**Q: How do I switch on prompt caching in the Claude API, and what tends to go wrong?**

Prompt caching is controlled with `cache_control`. It offers cache durations, brings pricing benefits, and supports pre-warming the cache. Three pitfalls deserve attention. First, pre-warming rejects certain things, so learn what they are before you write a pre-warming step. Second, some changes invalidate the cache, and you should know which ones your app makes. Third, the timing of concurrent requests matters, which is relevant if you send several at once. Anthropic's prompt caching documentation covers each of these and has implementation examples. For a request that misses the cache anyway, Claude Platform offers cache diagnostics to find the reason.